**The failure case in a brand skill prompt**

A failure case is the part of a prompt that says what a skill does when something breaks the rules. For a brand skill built in Claude Cowork, such as the reusable /on-brand command, an example is "refuse off-brand patterns with a short reason." This instruction is what makes the skill enforce the brand rather than suggest it. The short reason has its own job: it teaches the person who gets refused.